**Can I still fetch files from a project its user removed?**

*A user deleted one of the newer coordinated projects yesterday. I figured I'd find it in List projects with `deleted_at` filled in and pull its attachments from there. It isn't listed. Bug?*

This is expected behavior. The `deleted_at` pattern belongs to classic projects: when a user deletes one, the Compliance API keeps listing it with that field set. A project in the new projects experience (`is_coordinated` is `true`) is handled differently. Once a user deletes it, the API stops returning the project and its files, and the project's sessions are deleted along with it. A Claude Enterprise integration therefore has two cases to cover: a listed project with `deleted_at`, and a project that is no longer returned.